At a satellite imagery company, the platform lead asks how much Claude Code work happens in remote sessions compared with local ones. A developer starts guessing from terminal names, treating `tmux` as a hint.

Guessing is unnecessary, because the Claude Code Analytics API, an Admin API endpoint that returns one day of metrics per query, gives every record a boolean `is_remote`. It is `true` for usage from remote Claude Code sessions and `false` for local sessions. The terminal is a separate dimension, `terminal_type`. In Python, with `records` holding the day's `data` entries:

```python
remote = sum(r["core_metrics"]["num_sessions"] for r in records if r["is_remote"])
local = sum(r["core_metrics"]["num_sessions"] for r in records if not r["is_remote"])
```

A person who worked both ways that day has separate records for each value, so one email can contribute to both sums.